# Interview questions on Resumable Messages, with model answers

These questions cover Resumable Messages, the beta feature (header `resumption-2026-10-08`) that lets Claude continue a paused turn when the client returns a resumption token.

**How do you obtain the response that you inspect for a token?**
I stream the request, as I would any long one. With the Python SDK I call `stream.get_final_message()`, which gives the same fields as a non-streaming response. Working from raw events, I build the message myself and drop from `content` each block that closes with `incomplete: true`.

**Is `stop_reason` equal to `max_tokens` enough to resume?**
No. The deciding value is the type of `stop_details.resumption`, which must be `available`. With the final message in `paused`:

```python
resumption = None
if details := paused.stop_details:
    match details.type:
        case "max_tokens" | "server_timeout" | "pause_turn":
            resumption = details.resumption

should_resume = resumption and resumption.type == "available"
```

**What happens in each round while a token is available?**
The response's `content` goes into the turn's `assistant` message, `resumption.token` takes the token from that same response, and the request is sent again.

**A resuming request fails. Why not retry at once?**
Server tools may execute again during the retry, so there can be side effects. A retry that the API serves is also billed.

**The service moves from the Claude API to a cloud platform. What changes first?**
Authentication changes first. On the Claude API, requests could draw an access token from an interactive CLI sign-in or use another credential. On the cloud platform they use its own credentials. I would also study its specific rules in advance, because some guard against a lost token or a higher cost.